**Q: What should I have ready before starting the risk assessment in the Bio-Research plugin, and how long does the first step take?**

Phase 1 of the Risk Assessment and Assumption Analysis skill in Anthropic's Bio-Research plugin is called Extract Project Assumptions and is allotted 10-15 minutes. The skill tells Claude to gather three things. First comes the project summary from Skill 1: the biological question, the technical approach and what is novel about it. Second is the project horizon, meaning how many months or years the work is expected to take and what your role is, such as graduate student, postdoc, PI or startup founder. Third is your initial risk sense: what keeps you up at night about the project and which assumption is the scariest.